`BetaManagedAgentsWebFetchToolConfigParams` is the SDK type that represents a `web_fetch` entry in `configs`, the per-tool override list of the Claude Managed Agents agent toolset. Java, C# and PHP each construct it in their own style.

Java uses a builder passed to `addConfig` (the `...` marks the settings):

```java
.addConfig(BetaManagedAgentsWebFetchToolConfigParams.builder()...build())
```

C# uses an object initializer:

```csharp
new BetaManagedAgentsWebFetchToolConfigParams { Enabled = false }
```

PHP uses the static `with` method:

```php
BetaManagedAgentsWebFetchToolConfigParams::with(enabled: false)
```